**Q: Session created. Which TypeScript calls get a Managed Agents conversation going, and in what sequence?**

Three steps: open the stream, send a `user.message` event, then iterate over the stream.

```ts
const stream = await client.beta.sessions.events.stream(session.id)
await client.beta.sessions.events.send(session.id, {
  events: [{ type: 'user.message', content: [{ type: 'text', text: 'Hello' }] }],
})
for await (const event of stream) { /* ... */ }
```

`events.send` takes the session ID and an `events` array, and the message's `content` is an array of blocks, here a single `text` block. Keep the `stream` line on top. When the send comes first, the Claude Managed Agents session may emit its earliest events before your consumer is attached, and your loop misses them.